# Troubleshooting: Claude Has Trouble Telling the Parts of a Prompt Apart

**Likely cause:** The prompt lacks clear boundaries between its sections.

**General fix:** Enclose each section in XML tags, which are an opening label like `<docs>` and a closing label like `</docs>`. The technique pays off most when a prompt carries large amounts of context or data, and it is particularly valuable in complex prompts where instructions, data, examples and other content types appear together.

## Case 1: Instructions blur into a long dataset

A prompt asks for an analysis of 20 pages of sales records and places the records directly beside the request. Claude might have trouble separating what it was told to do from what it was given to analyze. Put the records between `<sales_records>` and `</sales_records>`, and leave the instructions outside.

## Case 2: Code and documentation run together

In a debugging request with no delimiters, Claude is left to guess which lines are the buggy code and which are documentation. Give each its own tag:

```
<my_code>
{code_to_debug}
</my_code>

<docs>
{documentation}
</docs>
```

Claude can then easily pick out what needs debugging and what serves as reference material.

## Case 3: Inserted values are not marked as input

A template for meal plans inserts values from a dictionary called `prompt_inputs`, and nothing shows that they came from outside. Collect them in one descriptive tag:

```
<athlete_information>
- Height: {prompt_inputs["height"]}
- Weight: {prompt_inputs["weight"]}
- Goal: {prompt_inputs["goal"]}
- Dietary restrictions: {prompt_inputs["restrictions"]}
</athlete_information>
```

The block states explicitly that these four values are external input about the athlete and not part of the instructions.